The Finance & Accounting plugin in Anthropic's knowledge-work-plugins repository provides five slash commands, which a user types to start a specific accounting task. They are `/journal-entry`, `/reconciliation`, `/income-statement`, `/variance-analysis` and `/sox-testing`. In order, they handle journal entry preparation, account reconciliation, income statement generation, variance/flux analysis and SOX (Sarbanes-Oxley) compliance testing.